**I'm writing a Go helper that loops over tools for Claude and has to know which kind each one is. Is there a built-in check?**

Use `param.IsOmitted(any)`. In the Anthropic Go SDK it confirms the presence of any request field tagged `omitzero`, and that includes the variant fields of a request union. A union such as `anthropic.ToolUnionParam` is a struct with one `Of`-prefixed field per variant, of which only one can be non-zero, so testing a variant tells you what the value holds:

```go
for _, tool := range tools { // []anthropic.ToolUnionParam
	if !param.IsOmitted(tool.OfTool) {
		fmt.Println(tool.OfTool.Name)
	}
}
```

The function is meant for `omitzero` fields. Required primitives don't carry that tag. The `param` package is imported from `github.com/anthropics/anthropic-sdk-go/v2/packages/param`.